**What the Claude for M365 401 error advises**

The 401 error in the Claude for M365 Office add-ins continues past its first sentence on three connection types: LLM gateway, Microsoft Foundry, and Vertex AI with `gcp_base_url`. It says to try again and to contact the administrator. Where a new sign-in can bring a new token or key, such as with Microsoft Entra ID or Google sign-in, it also suggests signing out and back in. In Outlook, a sentence about which models Outlook needs can take the place of the try-again sentence.